A sales analyst sets up an overnight scheduled task in Claude Desktop that should send a report to the team's file server. In the morning the report hasn't moved, and she suspects the connection is broken.

Her administrator had already turned on `mcpFileUploadsEnabled` and `mcpFileDownloadsEnabled`, the managed keys that allow file uploads to and downloads from managed MCP servers. What's missing is her approval. Claude Desktop v19.56994.1 (2026-12-22, also covering 19.56994.0) changed both keys so that Claude asks once per server before the first file it sends, and before the first file it saves. A scheduled task moves no files until a user approves.

She approves the request for that server. Since the question is asked per server, a second MCP server needs its own approval.